**Who actually picks the winning supplier when using the supplier-quote-request skill from the Claude for Manufacturing plugin?**

The buyer does. In Step 13 the skill gives a recommendation with reasons for and against, on a page that leads with the recommendation and the next-step question, but its instruction is "Never award." Only after the buyer states a decision and gives their name does the skill write the selection record, which captures who decided and when. One handoff can follow: if the sourcing event was triggered by a quote, the awarded bid is passed to the plugin's `quote-build` skill as a sourced outside-processing line.